**Why a session cannot be archived yet**

Neither archiving (history preserved, new events blocked) nor deletion (record, events, and sandbox gone for good) is possible while a Claude Managed Agents (beta) session is running. It must reach `idle` first. If you already sent `user.interrupt` and the session is still `running`, an open workflow run may be the cause, as interrupts leave such runs going. Ask the agent to stop them by sending a `user.message` as well.